**Starting a fresh Cargo project today and I want Claude in it. What do I add, and how stable is it?**

Add Anthropic's Rust SDK from crates.io:

```bash
cargo add anthropic
```

The Rust SDK launched in public beta on December 16, 2026, as a client for calling the Claude API from Rust. Stability was the caveat at launch. The SDK had not reached version 1.0, and until that version a minor release could include breaking changes. A minor version bump was therefore no promise that your code would keep working unchanged, so test each upgrade before you merge it.